**`mid-conversation-output-config-2026-07-01`**

`mid-conversation-output-config-2026-07-01` is the beta header that lets a Claude API system message carry a new `effort` setting, so the prompt cache is preserved. The message goes in `messages[]`, has an empty `content` array, and holds the value in `output_config`:

```
{"role": "system", "content": [], "output_config": {"effort": ...}}
```

It is offered on Claude Fable 5.2, Mythos 5.2, Fable 5.1, Mythos 5.1, Opus 5.6, Opus 5.5, Opus 5, Sonnet 5.6, Sonnet 5.5 and Haiku 5.5 (thinking on only).